**Q: We started using Claude Code a little while ago, and now I'm curious how much use it's really getting. I was about to send around a survey. Is there any data on this already, and what would it even be called?**

The term you want is usage analytics, and they are available for Claude Code. Usage analytics means data about how a product is being used, which here is Claude Code, Anthropic's way to use Claude in your terminal to write, review, and ship code. Before you write that survey, read the Claude Help Center article titled "Claude Code usage analytics" to see whether it answers your question.